# Connector inventory for administrators of Claude for Legal

Anthropic's Claude for Legal plugins ship MCP connectors, servers through which Claude reads a team's data and, where scoped, writes to it. This inventory sorts the connectors outside legal research by the kind of account behind them.

**Your workspace, account or tenant**

- Slack serves all plugins: it reads channels, searches, and sends messages and canvases.
- Google Drive also serves all plugins: it reads docs, sheets and slides and fetches by link.
- Box serves `corporate-legal`, reading files and folders in VDRs (virtual data rooms) and matter rooms from your tenant.

**Customer workspace**

All three belong to `product-legal`. Linear and Atlassian (Jira) act as launch tracker and issue tracker, and Asana handles launch and project tracking.

**Customer subscription**

These need the customer's own account and API key, configured in each plugin's `.mcp.json` or via `claude mcp` in Claude Code.

| Connector | What it gives Claude | Plugins |
|---|---|---|
| Ironclad | Contract register, renewal dates, clauses | `commercial-legal` |
| DocuSign / DocuSign CLM | Envelope status, executed contracts, CLM metadata | `commercial-legal` |
| iManage | DMS (document management system) matter workspaces, document versions | `commercial-legal`, `corporate-legal` |
| Definely | In-document drafting, defined-terms checks | `commercial-legal`, `corporate-legal` |
| TopCounsel | Matter routing, outside counsel panel | `commercial-legal`, `corporate-legal`, `litigation-legal` |
| Everlaw | E-discovery productions, tagged sets, chronologies | `litigation-legal` |
| Aurora | Clinic-style matter management and calendaring | `litigation-legal` |
| Courtroom5 | Self-represented litigant workflow | `legal-clinic` |
| Lawve AI | Contract review assist, clause libraries | `legal-builder-hub` |